**Summarizing a pull request with a Claude Code skill**

For Claude to summarize a pull request from its real diff, comments and changed-file list, a Claude Code skill can fetch all three with the GitHub CLI before Claude sees the prompt. Each `` !`<command>` `` placeholder is replaced by that command's output, so the data is already in place alongside the task text.

```yaml
---
name: pr-summary
description: Summarize changes in a pull request
context: fork
agent: Explore
allowed-tools: Bash(gh *)
---

## Pull request context
- PR diff: !`gh pr diff`
- PR comments: !`gh pr view --comments`
- Changed files: !`gh pr diff --name-only`

## Your task
Summarize this pull request...
```

The frontmatter forks an `Explore` subagent and allows `gh` through Bash. This is the `pr-summary` skill.